Thirty days is how long a Zoom meeting recording stays recoverable after being moved to trash, the Zoom plugin's Recording Download Pipeline guide says. A permanent removal is also possible through the API by sending `action: 'delete'` with the DELETE request to the meeting's recordings endpoint. The example code in the guide takes the recoverable route:

```javascript
params: { action: 'trash' }
```

Both outcomes are selected by the same request parameter, `action`, whose two values shown are `trash` and `delete`.